Concept Map and Document Critique are built-in templates of Playground, the Claude marketplace plugin that generates interactive HTML explorers called playgrounds. Concept Map is intended for knowledge mapping and for educational tools. Document Critique is intended for review workflows, and it includes approve/reject actions. The plugin has six templates in all, and these are two of them.